If agents should read only from a known group of domains and their subdomains, a self-hosted Claude Managed Agents server can enforce that for all of them. The restriction covers which sites agents can read, and it leaves search queries alone: every query is still sent to the search service. The setting that creates this restriction is `web_tools.allowed_domains`, and it can't be combined with `web_tools.blocked_domains`.